What value should a developer pick for sampling when calling Claude Fable 5.2? None at all, according to Anthropic's guidance. A request to `claude-fable-5-2` should carry no `temperature`, no `top_p` and no `top_k`. Sending them carries a risk, because certain values make the API respond with a 400 error. The rejected values are spelled out on the Claude Platform documentation page titled Sampling parameters.